A clinic, legal aid or government lawyer setting up Anthropic's employment-legal plugin is asked about supervision: the reviewer of work product, the chain that signs off on client communications, and whether each matter has an assigned supervising attorney of record. Someone in-house or at a midsize or large firm gets different questions, covering reporting line, approval of terminations that exceed the severance threshold, and sign-off on reductions in force (RIFs). Both branches are defined in the cold-start-interview skill of the claude-for-legal repository.